"Helps with files" would tell Claude very little about an Agent Skill: it has no key terms, it is vague about the function, and it never says which requests call for the Skill. A better text might read "Retrieves revenue metrics from BigQuery. Use when the user asks about revenue." That version is specific, carries key terms, and pairs what the Skill does with when to use it. The place for it is the `description` field in the YAML frontmatter of `SKILL.md`.